After tallying transcripts for a Claude-powered legal-contract clause finder, a developer discovers that the instruction to narrate each step almost never shows up in Claude's output. He writes a ticket titled "Delete narration block, save money" and expects a visible drop in spend.

The drop will not come. His tally is a corrected engagement count: occurrences in transcripts of the artifact an instruction demands, minus the prompt's own occurrences of that marker. When this count is near zero, Claude is ignoring the text. Such text is dead weight, and it is nearly free while it stays cached, so deleting it will not cut cost.

The savings estimate on the ticket should be removed. His effort belongs with instructions that have high corrected counts and trigger redundant actions, since prompt cost scales with extra actions. "Nearly free" depends on caching, so he should check that `cache_read_input_tokens` is nonzero.